**What effort applies when I set none?**

*I never specify effort in my Swift app. I've been assuming that means "high" no matter which Claude model I pick. Correct?*

There is no single default to rely on. When a request carries no effort, the Claude API applies that model's own default level, and defaults vary between models.

Claude defines five effort levels: `low`, `medium`, `high`, `xhigh` and `max`. Support varies as well. In Claude for Foundation Models, the beta Swift package for the OS 27 betas, each `ClaudeModel` value declares which of the five its model takes, and certain models take no effort setting whatsoever. If you want one specific level on every request, pin it with the `fixedEffort:` argument of `ClaudeLanguageModel`, using a level that your model accepts.